**A coworker tried our staging login and our callback logged `access_denied`. She has a valid Claude account and never clicked cancel. The app isn't published yet. What's going on?**

Check whether she's on the app's **Test users** list. A Sign in with Claude OAuth app (in beta) that is still in testing lets only its test users sign in. Anyone else sees a message that the app is in testing, and if that person returns to your app, the app receives `access_denied`.

Having a Claude account isn't enough, and colleagues must be added like anyone else. In the Claude Console, open the app's **Settings** tab, enter her Claude account email address under **Test users**, click **Add**, and click **Save changes**. The list holds up to 10 people.